Fine-grained tool streaming, the Claude API feature for unbuffered delivery of tool input, supports these models, grouped by family:

- Fable: `claude-fable-5-2`, `claude-fable-5-1`, `claude-fable-5`
- Mythos: `claude-mythos-5-2`, `claude-mythos-5-1`, `claude-mythos-5`, `claude-mythos-preview`
- Opus: `claude-opus-5-6`, `claude-opus-5-5`, `claude-opus-5`, `claude-opus-4-8`, `claude-opus-4-7`, `claude-opus-4-6`, `claude-opus-4-5-20251101`
- Sonnet: `claude-sonnet-5-6`, `claude-sonnet-5-5`, `claude-sonnet-5`, `claude-sonnet-4-6`
- Haiku: `claude-haiku-5-5`, `claude-haiku-4-5-20251001`

It is enabled with `eager_input_streaming` on a user-defined tool in a streaming request.